**Status line shows `--` or blanks in Claude Code**

Seeing `--` or empty values in the bar at the bottom of Claude Code can mean that the first API response hasn't completed yet. Until it does, fields in the session JSON passed to your status line script may be `null`. If several messages go by and the values are still empty, restart Claude Code. For the early nulls, the script should supply fallback values, and in jq that means adding something like `// 0` to the filter:

```bash
jq -r '.context_window.used_percentage // 0'
```